An engineering manager proposes a simple safeguard for an agent that will triage alerts through the night: someone reviews each action before it happens. A colleague points out that nobody will be awake to do it.

Anthropic makes the colleague's point in its November 12, 2026 announcement of self-hosted Claude Managed Agents. When an agent runs unattended inside code and systems, Anthropic argues, a person can't be relied on to check every step, so the limits have to be built into the system itself. In its words, "agent security starts with architecture."

This is why Anthropic designed Managed Agents around four principles. The harness that calls Claude is split from the sandbox where code runs, credentials stay out of the sandbox, network access can be limited, and every session leaves a full record. The manager can plan around those built-in limits.